`useScreenshare()` manages screen sharing in `@zoom/videosdk-react`, the React SDK for the Zoom Video SDK. The hook returns two things, `ScreenshareRef` and `startScreenshare`. The first is handed to `LocalScreenShareComponent` as its `ref`, and the second is a function that begins the share when called, for instance as `startScreenshare({ audio: true })`.

```tsx
const { ScreenshareRef, startScreenshare } = useScreenshare();

return (
  <div>
    <LocalScreenShareComponent ref={ScreenshareRef} />
    <button onClick={() => startScreenshare({ audio: true })}>
      Start Screen Share
    </button>
  </div>
);
```